# Anatomy of one `subprocess.run` call

Anthropic's Python orchestration mode example for the Claude API lets `claude-opus-5-6` and its parallel subagents request shell commands through the `bash_20250124` tool. The function `run_bash` executes them locally. Its docstring reads "No sandbox: example code only", and this is its core:

```python
without_keys = ["env", "-u", "ANTHROPIC_API_KEY", "-u", "ANTHROPIC_AUTH_TOKEN"]
try:
    proc = subprocess.run(
        [*without_keys, "bash", "--norc", "-c", command],
        cwd=WORK_DIR,
        capture_output=True,
        text=True,
        errors="replace",
        timeout=BASH_TIMEOUT_SECONDS,
    )
except subprocess.TimeoutExpired:
    return f"command timed out after {BASH_TIMEOUT_SECONDS}s", True
```

| Piece | Job |
|---|---|
| `env -u ...` | Removes both Anthropic credential variables before bash starts. |
| `--norc` | Skips `~/.bashrc`, which could export those credentials again. |
| `cwd=WORK_DIR` | Uses `os.getcwd()`, the directory from which the example was launched. |
| `timeout=` | Allows 60 seconds per command. |
| `except` | Turns an expiry into an error result (`True`) instead of an uncaught exception. |

The working directory explains how a project is selected: the example has to be started inside it. One exception exists. When the `DOC_TEST_MODE` environment variable is set, `WORK_DIR` becomes a temporary directory holding a small Fibonacci `sample.py`, and that directory is deleted on exit. The variable serves an automated test harness and should stay unset for real runs.

After the process finishes, stdout and stderr are joined and stripped. Anything beyond `TOOL_RESULT_MAX_CHARS` (8000) is cut off, which keeps a runaway command from flooding the context window.

None of these pieces confines the command. Unsetting two variables and limiting time and output leaves it running with the full permissions of the launching process.